**I've built agent pipelines before, so let me test my reading. In clinical-note-extract, the agent that reads the note has no tools at all, so text inside a note can't trigger a write or a network call. Right?**

Yes. Workers in clinical-note-extract, a skill in Anthropic's experimental Claude for Healthcare plugin, run as the `note-extract-worker` subagent, defined in `agents/note-extract-worker.md` with this setting:

```
tools: []
```

The skill's README says this means untrusted note text structurally cannot reach write or network tools. The workers also follow the 7 hard rules in `references/rules.md`.

Isolation goes one step further: each worker sees exactly one note in a clean context. The README sums up that design as "no in-context batching, no recall collapse."